Claude Tag settings are the place to give Claude instructions for a single Slack channel or a single workspace. They are the alternative to a Bundle, which is a named set of access with optional instructions that can be attached in several places. Terraform is a further option for organizations that already use it: they can manage Claude Tag with Terraform. The Claude Tag API itself is in beta and open to Claude Enterprise organizations only.